The SDK worker on a `self_hosted` Claude Managed Agents environment gives the agent a synced local copy of each memory store, not a live mount. Memory stores (public beta) are collections of text documents that persist across sessions. The worker downloads every attached store to `/mnt/memory/<store-name>/` and reconciles that directory with the store on an interval. Two consequences follow: other sessions see a write only after a sync has happened, and when the local copy and the store conflict, the store wins.